**Q: I haven't settled which residue range of my target we'll express for the binding assay. Can I start designing with Binder Gauntlet on a rough version and fix the boundaries later?**

The Binder Gauntlet guide says to settle it first. For this Claude Code skill, which designs and screens de novo miniprotein binders, the target sequence you supply should be the exact construct you would express for an assay. The guide's reason is that every score in the run uses this chain.

You provide the construct as a UniProt accession and residue range plus a FASTA file, and it is a required input. The public sample target shows the form: the IgV domain of human PD-L1, UniProt Q9NZQ7, residues 18–132.